**When a request to Claude Mythos 5.2 fails, we strip some content, retry, and don't record the change. We also snip anything after the cache breakpoint. Which flag makes this safe?**

No flag does. Both practices are Tier 4 ("stop") causes of preserved-thinking breaks on the Claude API, where `thinking` blocks must match the conversation that produced them. The tier covers prefix surgery to save cost (snipping, pruning old tool results, removing content after a cache breakpoint), a missing predecessor, and an unrecorded strip-and-retry. These have no workaround, so stop doing them. There is one exception to leaving history alone: a secret, personal data or injected text should still be removed.